**Adding a skill and seeing all skills**

A freelance developer named Tomás is building a small admin screen for a bakery chain. One button should add a new skill, and a table below it should show the skills that exist. He assumes he must look up two different URLs.

In the Claude platform's Skills API, both actions share the path `/v1/skills`, and the HTTP method decides which one runs:

```
POST /v1/skills    Create Skill
GET  /v1/skills    List Skills
```

The button should send **POST** to `/v1/skills`, the operation called Create Skill. Filling the table takes a **GET** to `/v1/skills`, the operation called List Skills. Neither path includes a skill ID. If Tomás wires the button to GET by mistake, he calls List Skills and creates nothing, so the method is the first thing to check when the button appears not to work.